A front-end developer at a small online bookshop is rebuilding the checkout form. She wants the dropdowns and buttons to be usable by people who navigate with a keyboard or a screen reader, and she would like Claude to have the relevant reference material within reach while they work together.

The React Aria plugin in the Claude marketplace on claude.com is aimed at this kind of job. Its listing describes it in one line: "Build accessible UI components with React Aria." UI stands for user interface, the controls that people see and operate. What the plugin supplies is a set of tools for browsing the React Aria documentation. She finds the listing at https://claude.com/marketplace/plugins/react-aria and uses its "Add to Claude" link, which opens in a new tab.